Pasting a complete API reference into Claude Code's project instructions adds little, because Claude is able to read the code itself. A record of past changes, a restatement of what the directory layout already shows, and rules the team wishes it followed but doesn't are likewise not worth the space. Leave all four out when writing or trimming `CLAUDE.md`, the file that Claude Code reads automatically at the start of a session.